**I've got my Daily folder working for briefings in Claude Cowork, but I don't want to restate my priorities and the stuff I've muted every morning. Any fix?**

Create a project from that Daily folder. The Daily folder is the working folder where Claude Cowork writes each morning briefing and evening wrap as a dated `YYYY-MM-DD.md` file. Making a project out of it keeps three things attached: your priorities, your mute list and your preferred tone. With those tied to the project, the briefings and wraps Claude writes in the folder have your preferences at hand from one day to the next.